Changing one setting of a Claude Managed Agents agent does not require resending its whole configuration. A request body that contains only a new description leaves the agent's name, system prompt, model, tools, skills and metadata exactly as they were:

```json
{"description": "updated"}
```

This works because omission means "preserve" for every configuration field of the beta Update Agent endpoint, `POST /v1/agents/{agent_id}`, where each body parameter is marked optional.